The written-consent skill in Anthropic's corporate-legal plugin (anthropics/claude-for-legal) shows a stop message when a board consent on a major action is wanted for signature the same day. For a user with no outside counsel engaged, the message says their professional regulator can point them to a lawyer referral service that can find one same-day if needed. The regulators it names are the state bar in the US, the SRA or Bar Standards Board in England & Wales, and the Law Society in Scotland, NI, Ireland, Canada or Australia. Elsewhere it refers to the jurisdiction's equivalent.